Writes are landing again in the Amazon S3 bucket behind a genealogy research assistant, three hours after they stopped, and the developer is about to mark the incident resolved. Two steps are still outstanding.

The bucket is customer-owned storage for Enterprise Frontier Safeguards (EFS, in beta). When Anthropic can't write to such a bucket for more than about an hour, the Anthropic account team must be told at once, and told a second time when the bucket works. At three hours, this outage passed that threshold, so the all-clear message is due now, along with the first report if nobody sent it.

The other step belongs to Anthropic: after the customer restores the bucket, Anthropic has to run a recovery, and that recovery isn't guaranteed to succeed. To avoid losing data, restore the bucket as soon as possible in any such failure.